Nobody else will announce or answer it, so a customer who owns their bucket needs two things in place: alerts that fire on new files, and a way to reply with a response file (on Google Cloud Storage, within the customer's own folders). No notice comes from Anthropic, and the platform company is unable to respond in the customer's place. The item in question is a Safety Case from Enterprise Frontier Safeguards on Claude Platform.